**One catch block for all streaming errors in my Claude Managed Agents client: fine or not?**

Use two, as Anthropic's TypeScript reference custom tool loop does. The inner one wraps reading an open stream and reconnects on every failure, because some runtimes raise their own error when a stream times out. The outer one wraps connecting and is stricter: it retries only an `Anthropic.APIError` with status 408, 409, 429, 5xx or no status, and throws everything else.

```typescript
} catch (error) {
  if (!(error instanceof Anthropic.APIError)) throw error;
  const status = error.status ?? 500;
  if (status < 500 && ![408, 409, 429].includes(status)) throw error;
} finally {
  stream?.controller.abort();
}
await sleep(1000);
```

The `finally` block aborts the old stream, and the loop waits 1 second before reconnecting. `sleep` is `setTimeout` from `node:timers/promises`.